**Retrospective: why our replayed table of Security posture controls drifted**

*What we built.* A job read `org_security_control_attestation_updated` activities from the Compliance API's Activity Feed and replayed them into a table with one row per security control. We labeled the table "current state". It soon disagreed with the Security posture page.

*What we found.*

1. **Rows were missing from the start.** Some attestations predated the point when the feed began recording these activities for our organization. Such changes, and any made while the Compliance API was off, never get activities later. The feed may also, rarely, miss any kind of change.
2. **Rows outlived their end dates.** The job stored `review_date`, the ISO 8601 date of the UTC day an attestation is due to end, but closed a row only on a new activity. Not all end dates get one.
3. **We trusted `lapsed` too far.** That action marks an automatic end and repeats the ended value in both `status` and `previous_status`. It can trail its cause, it never appears for manual controls, and some changes that could end an attestation produce none.
4. **The job discarded input.** It rejected any `control` outside a fixed list and handled a `null` differently from a missing key.

*What we changed.* Current results now come from the Security posture results endpoint, and the activities serve as a change log. The join between them keeps unmatched activities, since that endpoint can omit a control that an activity names. The parser passes through unlisted values of `control`, `action` and other fields, ignores unexpected fields, and treats missing and `null` alike. That last rule matters for `review_date`, which is absent on cleared attestations and on those saved without an end date.